`actions` and `records` are the two flexible metrics in the Common Room plugin's manager-report skill. `actions` is an action count and `records` is a count of distinct records. Both are filtered by `repMetrics` and can be grouped by any of rep, team, segment, sepDestination, repMetric, actionType, recordType, month or week. They are also the only metrics that accept `filters.repMetrics` and `sepDestinations`. Passing either filter with another metric produces the error "applies only to repAction metrics". A valid combination from the skill looks like this:

```
records by ["rep"], filters.repMetrics: ["recordsAddedToSep"]
```